**Q: Who gets the Admin tab on a Claude Tag channel's Configure page, and what's in it?**

Owners and Claude Tag admins see it. A Claude Tag admin is a member whose custom role includes the **Claude Tag Admin** permission, which is available on the Enterprise plan and lets them administer Claude Tag without the Owner role.

The **Admin** tab contains a **Channel settings** card, which holds some of the settings for that channel's scope from admin settings. It holds some of them, not all, so don't treat it as a full replacement for `claude.ai/admin-settings/claude-tag`. To reach the tab, select the **Configure** link in any Claude reply in the Slack channel, and the Configure page opens on claude.ai.